`managedMcpServers` is a managed setting added in Claude Code 2.1.259. It lets an organization provide HTTP/SSE MCP servers to every user. Each entry has the same shape as an entry in `.mcp.json`. One restriction applies: entries that name a command to run are skipped.